**One server per business function to save tokens**

Loading a separate integration for every application can overwhelm Claude's context window. An alternative is to build an MCP server around a business function or role, so that a single server reaches several applications. Four linked applications sit behind one such server, built for Customer Success at Workato. The benefit claimed in Anthropic's Workato case study, which names no model version for it, is lower token usage together with the best performance from Claude.